Prompt and tool call frames are the data that Inference hooks for Claude Enterprise send to an organization's AI security server for the `prompt` and `tool_call` events. In them the server can see message text, tool calls along with their results, and text extracted from attachments. Three things never appear in these frames: system prompts, raw file bytes and raw image bytes.